A test-generation service counts finished helpers in a progress bar. It worked until the developer opened each helper's individual feed and reused the same handler. Now helpers are ticked off as done the moment they are given their assignment.

The handler treats `agent.thread_message_received` as "a subagent finished", and that reading fails on a child stream. In Claude Managed Agents (beta) multiagent sessions, each agent runs in a thread with its own event stream, and the direction of a message event is relative to the thread whose stream carries it. The coordinator is not the fixed reference point. A single delegated task shows up as `agent.thread_message_sent` on the primary stream, which is the session-level one, and as `agent.thread_message_received` on the child's own stream. The handler needs to know which stream it is reading, and on a child stream it should treat that received event as an incoming message, here the assignment.